# `parentSettingsBehavior` in server-managed settings

`parentSettingsBehavior` has to be set to `"merge"` inside the server-managed settings themselves to keep Claude Desktop's policy values in Code sessions. This applies when Claude Desktop on third-party (3P) uses the Claude API as the inference provider and the organization that owns the credential has server-managed settings. While those settings apply, Claude Code by default ignores most keys in its file, OS profile, or `HKLM` registry policy on the device. A `"merge"` set in one of those device locations has no effect.